**Q: I only want to run analysis on Zoom meeting video, not archive it. I'm guessing I can ask the Windows Meeting SDK for a smaller picture and save some CPU. Is that true?**

It is. The raw video resolution is selected with `setRawDataResolution` on the video helper object. The Zoom plugin's raw video capture guide for the Windows Meeting SDK shows both ends of the trade-off:

```cpp
// Lower resolution = less CPU/bandwidth
videoHelper->setRawDataResolution(ZoomSDKResolution_360P);  // Good for analysis

// Higher resolution = better quality
videoHelper->setRawDataResolution(ZoomSDKResolution_1080P); // Good for recording
```

For an analysis workload, `ZoomSDKResolution_360P` is the choice the guide marks as suitable, because it uses less CPU and less bandwidth. An app that records meetings would choose `ZoomSDKResolution_1080P` instead, since it gives better quality.